**Decision guide: `crm-autopilot` finds no deal to log against**

The `crm-autopilot` skill in Anthropic's small-business plugin can look for an open HubSpot deal and come back with nothing. Its gotchas reference separates two causes, and each has its own response.

**Does the CRM hold any contacts or deals at all?** The skill tells Claude to answer this first by checking the counts, which is its Step 3.

*If both counts are zero:* the portal (the owner's HubSpot CRM) is brand new, and the failed lookups only resemble a data problem. Asking which deal to use makes no sense, since there is no deal to pick. Proposing records one by one would let a logging run seed the CRM in place of the owner's own setup. Claude should tell the owner that the CRM looks brand new and offer two paths: hold the call log in the spreadsheet CRM until the CRM is populated, or, on HubSpot, start HubSpot's own setup. In the reference's words, "An empty portal is a setup question, not a resolution problem."

*If records exist but no open deal matches:* Claude should ask the owner. The Good example says, "No open deal found for Sarah Lin at Acme. Which deal should I log this to?" It lists "Acme Q2 Expansion (closed-won Feb)" and "Acme Renewal 2027 (open)" as options, then offers to skip logging for now.

**Should Claude create a deal to resolve the gap?** No. The skill forbids creating one on the owner's behalf. According to the reference, duplicate deals divide activity history, confuse reporting and are very hard to untangle in HubSpot, and the owner typically discovers them weeks afterward through a forecast that looks wrong.